**Desktop extensions for development tools and databases**

Desktop extensions are what enterprises build to connect Claude securely to development tools and databases. With this approach, the enterprise keeps complete control over authentication, authorization and audit logging. A desktop extension is an installable package that runs a Model Context Protocol (MCP) server locally on the user's machine for Claude Desktop.